**Installing by name: `commit-commands@claude-plugins-official`**

`commit-commands@claude-plugins-official` is an example of the name used to install a Claude Code plugin, here one from the `claude-plugins-official` marketplace. A marketplace is a catalog of plugins, and you add it to Claude Code once. After that, you install plugins from it by name. The path has three steps: the marketplace lists the plugin, you install that plugin as a single unit, and Claude Code loads its components, such as skills, agents, hooks, and MCP servers.